**Workflow review: a colleague's plan for audit prep with Claude Cowork**

A colleague drafted this plan for organizing SOC 2 audit documents with Claude Cowork in the Claude desktop app:

```
1. Open each file and rename it by hand so Claude can tell what it is.
2. Set aside the "to be organized" folder of scans and downloads.
3. Send the files to Claude in small batches by document type.
4. Prompt: "Organize these files."
5. Skip any questions Claude asks.
```

**Step 1 can go.** Claude reads each file to understand what it is, so renaming or sorting beforehand is unnecessary.

**Step 2 removes the best starting point.** A pile of random scans and downloads is where Claude should be pointed, alongside the polished files. It works out what a badly named file is from the file's content.

**Step 3 adds work.** Claude can take in an entire folder of policies, procedures, contracts, evidence, and scans at once.

**Step 4 is missing the key input.** Claude needs the audit scope or control framework to categorize documents against. Naming the scope, for instance security, availability, and confidentiality, lets it sort the files, rename them to match, and flag documentation gaps.

**Step 5 costs quality.** After the first prompt, Claude may ask about audit scope and requirements, then list its steps and mark each one done. Answering those questions helps it work more independently and deliver results that are closer to finished.

The revised plan is shorter: share the whole folder as it is, state the scope, and answer what Claude asks.